Tomás, who administers software for a chain of hotels, first hoped to have Claude chats vanish after one week. His manager then suggested "three months," and Tomás began counting calendar days to see whether that meant 89, 90 or 92.

Custom data retention controls on a Claude Enterprise plan, which govern how long chats and projects are stored, settle both questions. The shortest period allowed is 30 days, so one week is not possible. Every month is counted as 30 days regardless of the calendar, so a three-month period is exactly 90 days. As an Owner of the organization, Tomás can set that period himself. Once he saves, any data already outside the 90 days is deleted immediately and permanently.